**Q: Strange one: in a Managed Agents trace, an `anthropic.session.outcome_evaluation` span ends later than its parent turn span. Is my tracing broken?**

Your tracing is fine. The Claude API attaches `anthropic.session.outcome_evaluation`, the OpenTelemetry span for an iteration that evaluates an outcome, to the `anthropic.session.turn` span of the turn that started the iteration. That parent link holds even when the turn finishes before the iteration does, so the child can outlast its parent.

The API emits this span for Managed Agents sessions, its kind is `INTERNAL`, and it has no children, so there is nothing nested under it to look for.